A personal or service account Claude Developer API key can fail even though its owner is still in the organization and the key hasn't expired. Two causes are the owner losing access to a workspace and that workspace being archived. Either one disables a key that is scoped to that one workspace. This scope also explains why such a key can't be used in any other workspace.